A home-automation agent on Claude Opus 5.6 discovers devices as it works, and its developer adds a tool for each new lamp or thermostat in the middle of the loop.

The agent uses the Claude SDK's beta tool runner. In releases with the message thread helper, on platforms that support threads, the runner defaults to a message thread, the beta Messages API feature that stores the conversation server-side. On a thread, `system` and `tools` can't change between turns. The developer can create a new runner, and so a new thread, for each change, or create the runner with the thread off: `tool_runner(..., thread=False)` in Python, `toolRunner({ ..., thread: false })` in TypeScript.

If the conversation carries over, on Claude Opus 5.6 the change can invalidate earlier `thinking` and `redacted_thinking` blocks and cause a 400. Leaving those blocks out avoids it, and the model answers without that reasoning.